A classifier that sorts user turns into routine and hard adds its own wait, and it will sometimes label a turn wrongly. Both effects belong in any evaluation of the setup it serves. An application that already knows the task type of each turn can use that knowledge and skip the classifier. One of these two sources has to make the call whenever an application uses per-message effort on the Claude API to raise the effort level only on turns that need it.